# Amazon S3 and Google Cloud Storage compared for a customer-held EFS bucket

With Enterprise Frontier Safeguards (EFS) on Claude Platform, a platform company's customer can hold a bucket in Amazon S3 or in Google Cloud Storage. The steps from workspace creation onward are mostly shared, with a few differences in detail.

## What is the same

- **The create call.** On either cloud, the Admin API request that creates the linked workspace uses a credential that can attach storage. The one bucket registered for the customer goes into `safeguards_storage` and again into `transcripts_storage`.
- **How tests are sent.** Ahead of any real traffic, the platform routes test requests through the linked workspace with the customer's user profile ID.
- **Who checks.** The customer inspects their own bucket, and should allow for a delay before new objects appear.
- **Who handles a Safety Case.** The customer does. Anthropic doesn't notify them and the platform can't answer in their place, so they configure alerts for new files and reply with a response file.

## What differs

| Topic | Amazon S3 | Google Cloud Storage |
| --- | --- | --- |
| Account details the customer supplies | AWS account ID | Project number and project ID |
| What the test requests confirm | The attach took effect | Objects arrive |

Google Cloud Storage also names a location, the customer's own folders, which serves two purposes. During verification, the customer looks in those folders for the new objects. When a Safety Case needs an answer, the response file goes there too.

During the beta, talk to your Anthropic account team before attaching a customer's bucket on either cloud, because the attach can affect whether Transcripts and Safety Cases arrive in your organization's buckets, including your own.